"No Risk, No Interest" is a principle in the risk assessment skill (Skill 2) of Anthropic's bio-research plugin. It holds that the goal of a research project is not zero risk but risk that is understood, quantified and manageable. A neighboring principle, "Be Candid About Risk," concerns how ideas are presented. According to the skill, a scientist who acknowledges risk when presenting an idea makes the case more convincing, not less.